### Using `time.monotonic()` or `asyncio.wait_for()` around event polling

`time.monotonic()` gives a hand-rolled Python poll loop for Claude Managed Agents events a hard wall-clock deadline: track it at the loop level and exit explicitly once time is up. `asyncio.wait_for()` is the alternative, wrapped around the call. One of the two is needed because read timeouts in `requests` and `httpx` are per-chunk and reset on every byte. The loop-level pattern, with an arbitrary 300-second limit and a `poll_once()` function that you write:

```python
import time

deadline = time.monotonic() + 300
while True:
    if time.monotonic() >= deadline:
        break
    poll_once()
```